**I assumed that unlinking a Sign in with Claude user kills all of their tokens instantly. A colleague says no. Who's right?**

Your colleague. When a sign-in connection (the lasting link between your app and a user's Claude account) ends in the Sign in with Claude beta, each token follows its own timing:

| Token | After the connection ends |
| --- | --- |
| Refresh token | Stops working at once |
| Access token | Stops working within a few minutes |
| ID token | Stays valid until it expires, 10 minutes after issue |

Only the refresh token dies immediately. An ID token issued just before the unlink can remain valid for nearly 10 more minutes. The timing is the same whoever unlinks, your app or the user.